Reasoning settings in the Claude API, meaning thinking parameters and `output_config.effort`, invalidate a model-dependent share of the prompt cache. Changed thinking parameters always invalidate the messages cache, and they also invalidate the tool and system caches on models that render the thinking configuration ahead of those levels. A changed `output_config.effort` can invalidate the messages cache and, on some models, the tool and system caches as well. Sending the default effort explicitly is equivalent to omitting the field.